**Making Claude follow a cluster's package setup**

The administrator of a university computing cluster has already pointed pip and conda at the department's own package server. A climate researcher is about to connect the cluster to Claude Science in Claude, and the administrator asks which server Claude's installs will come from.

On a server, lab machine, or cluster, Claude installs from the HTTPS mirror named in that machine's `PIP_INDEX_URL`, `pip.conf`, or `.condarc`. The existing configuration is what Claude follows, so the administrator should confirm that one of those three names the department's mirror with an HTTPS address.

If the mirror needs a login, the researcher adds it to `.netrc` in her home folder on the cluster, not on her laptop.